Reviewing a junior teammate's pull request, Hana notices that the new tools have vague, noun-only names that say little about what they do. She turns to the MCP server best practices reference in the mcp-builder skill from Anthropic's anthropics/skills repository. It asks for tool names that are action-oriented, meaning they start with a verb such as get, list, search or create. Its snake_case examples show the style: `search_users`, `create_project`, `get_channel_info`. It also asks that names be specific, because a generic name could conflict with a tool from another MCP server. Hana's review comment asks her teammate to lead with the verb for each operation and to name the exact resource it acts on.